**`managed-agents-2026-04-01`: a prerequisite for the newer multiagent type**

`managed-agents-2026-04-01` is a Claude Managed Agents beta header, and the `multiagent_20261001` type needs it on platforms other than Amazon Bedrock, which does not accept the type at all. The SDK sets the header automatically on all `client.beta.agents.*` and `client.beta.sessions.*` calls, and multiagent sessions require no additional header. If the API rejects the type, show the user the error and leave the beta headers that the code sends unchanged.